**Can traces show why a response ended, or that it was refused?**

*Q: Need to count truncated and refused responses in Claude Code. Which attribute?*

Use `stop_reason` on the `claude_code.llm_request` span, part of Claude Code's tracing beta. It records the API response's `stop_reason`, with values such as `end_turn`, `tool_use`, `max_tokens`, `stop_sequence`, `pause_turn`, or `refusal`. For your two counts, filter on `max_tokens` and `refusal`. If your tooling follows the OpenTelemetry GenAI convention, `gen_ai.response.finish_reasons` holds the same value wrapped in a string array. Claude Code v2.1.341 or later also adds `refusal_category`, the category of a refused request. It is set only when a category is available, so count refusals from `stop_reason` and not from that attribute.